Priya's manager asks whether the workflow she built for Claude actually saves the sales team anything, or just feels tidier. She needs evidence.

Anthropic's Complete Guide to Building Skills for Claude answers this with performance comparison, a test meant to prove that a skill improves results versus a baseline without it. It uses the metrics set in the guide's Define Success Criteria step. The guide's illustrative comparison looks like this:

```
Without skill:
- User provides instructions each time
- 15 back-and-forth messages
- 3 failed API calls requiring retry
- 12,000 tokens consumed

With skill:
- Automatic workflow execution
- 2 clarifying questions only
- 0 failed API calls
- 6,000 tokens consumed
```

Those figures show what a comparison might look like. Priya runs her own task both ways and records repeated instructions, messages, failed API calls and tokens consumed.